`limit` sets the page size when listing Claude Managed Agents dreams; it defaults to 20 and accepts at most 100. The `page` cursor is the other pagination control. Results are the workspace's non-archived dreams, ordered newest first. Dreams are research-preview jobs on the Claude API that rebuild a memory store from past sessions. This Python SDK loop prints the ID and status of each one:

```python
for listed_dream in client.beta.dreams.list(limit=20):
    print(listed_dream.id, listed_dream.status)
```